Priya administers Linux build servers that can reach the internet only through a corporate proxy. Her developers use SSH remote sessions in Claude Desktop on third-party (3P), where the Claude Code engine runs on the server, and the engine can't reach the inference endpoint. Claude Desktop doesn't pass the device's proxy settings to the host, so the proxy has to be named on the host itself.

One option is Claude Code's settings on the host. Priya sets `HTTPS_PROXY` under `env` in the SSH user's `~/.claude/settings.json`:

```json
{
  "env": {
    "HTTPS_PROXY": "http://proxy.example.com:8080"
  }
}
```

The host's Claude Code managed settings also work, but a project's settings are the wrong place. If she creates the host's first managed settings for this purpose, she must also set `parentSettingsBehavior` to `"merge"` in them. Otherwise they replace the policy that Claude Desktop supplies for sessions on that host.